**Which error codes should my client handle for the Claude Tag List Bundle Domains endpoint? I assumed each would have its own HTTP status.**

They all use the same status. List Bundle Domains, the beta Claude API organization endpoint at `GET /v1/organizations/claude_tag/bundles/{bundle_id}/domains`, documents four specific codes, each returned with HTTP 403:

- `api_key_scope_missing`
- `claude_tag_writes_not_enabled`
- `compliance_configuration_restricted`
- `organization_level_scoped_api_key_required`

To tell them apart, branch on the value of `error.details.error_code` in the response body rather than on the status. `claude_tag_writes_not_enabled` is on the list even though this is a GET request. The endpoint can also return the Claude API's general HTTP errors, so keep a fallback branch for those.